750k words and 555k words are both quoted as the size of 1M tokens on Claude, and each is right for a different set of models. The larger estimate describes models from before the tokenizer changed. The smaller one, also expressed as 2.5M Unicode characters, describes the current tokenizer, which arrived with Claude Opus 4.7. A separate rough figure puts 200k tokens at 150k words.